**Claude Code v2.1.327 and Code Mode permission prompts**

Claude Code v2.1.327 is the version to update to, or past, for fewer permission prompts in Code Mode, the experimental feature in which Claude writes JavaScript that makes tool calls. Before that version, starting new code could trigger questions about the calls that remained in code that was already running. Those questions could come up even if the auto mode classifier, which reviews Claude's code, had allowed the new code.